"No error, so nothing broke," reasons the developer of an antiques-auction listing writer on Claude Mythos 5.2, after his pre-send size check came back with status 200. His app re-renders the `system` prompt between turns, and he has set `thinking.block_binding.prefix_mismatch_behavior` to "drop_block".

A success status proves little in that mode. The Claude API's token-counting endpoint, `/v1/messages/count_tokens`, runs the preserved-thinking check, which requires each replayed `thinking` block to match the conversation that produced it. When a block fails under "drop_block", the endpoint answers 200 and omits the dropped block from the total it returns. It also sends no `input_transformations` array, so the response does not list what was removed. To expose breaks on this endpoint he can replay in `error` mode, where the same request yields a 400.